`limit` is a value that a Claude 4.5 or later model can set in its search input when it uses Claude Platform's tool search tool, and it changes how many matching tools come back. Without it, a search returns up to 5. The Claude API runs the search, reports each match as a `tool_reference` block, and then expands those references into full tool definitions automatically, with no expansion step in the application's code.